A translation bureau's Python service should alert the glossary team when a request fails because of their uploaded terminology bundle, while any other rejected request should surface to the engineers as usual.

The bundle is a custom Agent Skill, a folder of instructions used through the Claude API's code execution tool. With the Python SDK, the pattern is to catch `anthropic.BadRequestError` around the call, check whether the error text contains `"skill"`, and re-raise everything else:

```python
client = anthropic.Anthropic()

try:
    response = client.messages.create(
        model="claude-opus-5-6",
        max_tokens=4096,
        container={
            "skills": [
                {
                    "type": "custom",
                    "skill_id": "skill_01AbCdEfGhIjKlMnOpQrStUv",
                    "version": "latest",
                }
            ]
        },
        messages=[{"role": "user", "content": "Check this brochure against the glossary"}],
        tools=[{"type": "code_execution_20250825", "name": "code_execution"}],
    )
except anthropic.BadRequestError as e:
    if "skill" in str(e):
        print(f"Skill error: {e}")
    else:
        raise
```

The alert to the glossary team belongs in the `if` branch. The bare `raise` passes unrelated bad requests up to the calling code.